A database administrator gets a request from the data team: they want their Claude agent to blend meaning-based and keyword search results into one ranking, and they ask whether the cluster needs an upgrade first. He wants to know the version requirement before promising anything.

The relevant example is the Claude Cookbook's MongoDB Atlas recipe for Claude Managed Agents. Its hybrid search combines `$vectorSearch` and `$search` results with reciprocal rank fusion through MongoDB's native `$rankFusion` stage, and that stage needs MongoDB 8.0 or later.

As of the recipe's publication in June 2026, every current Atlas cluster was on 8.0 or later, including the free M0 tier, so the requirement held by default on Atlas. The version to compare his cluster against is therefore 8.0. The notebook's `mongodb_on_cma` package also exports helpers named `server_version` and `supports_rank_fusion`.